For a bike-share operator's rider-help bot, a developer sketched an expense sheet with one row for input tokens, one for output tokens, and one per model, planning to copy the numbers from the Azure bill. The bot runs on Claude in Microsoft Foundry, and the bill doesn't have those rows.

Foundry is billed through the Azure Marketplace, and usage there is invoiced in Claude Consumption Units (CCUs) instead of per million tokens. The Azure bill carries a single CCU line item. Claude Platform on AWS works the same way through AWS Marketplace, with one CCU line on the AWS bill.

A CCU is a unit of measure that exists solely for Marketplace Platform invoicing; 100 of them represent $1.00 USD of fees. The expense sheet needs just one row to match the bill: the CCU quantity.